**Q: I'm an Owner in Claude for Government, creating an admin API key, and I can't select "Usage and cost reports". Is my role too low?**

Your role is fine. In the organization admin portal, Owners, Primary Owners, and tenant administrators can all choose what an admin API key reads, but each choice is selectable only when its matching setting is on:

| This key can read | Setting that must be on |
| - | - |
| **Compliance activity feed** | **Compliance API** |
| **Usage and cost reports** | **Analytics API** |

Check the **Analytics API** setting, because **Usage and cost reports** requires it. A key that reads both kinds of data needs both settings on when you create it.